Every time Mei rewrites the instructions for her language-tutoring app, she tries three sample questions, skims the replies and guesses whether things improved. She wants a real way to measure a change and better ideas about what to change.

Two consecutive modules of the Claude Academy course "Building with the Claude API" address this. "Prompt evaluation" covers the measuring: a typical eval (evaluation) workflow, generating test datasets, running the eval, model-based grading and code-based grading. "Prompt engineering techniques" covers the writing: being clear and direct, being specific, structuring with XML tags, and providing examples.

The course places evaluation first and techniques second, and each module ends with its own quiz. Following that order, Mei studies how to test a prompt against a dataset before she studies the four techniques for rewriting it.